**Getting output style files loaded in an Agent SDK run**

For a Claude Agent SDK agent to use an output style, a saved instruction file that shapes Claude's role, tone, and format, the SDK has to load it. Loading happens when `user` or `project` appears among the setting sources in the options. TypeScript code writes this as `settingSources: ['user']` or `settingSources: ['project']`. The Python spelling is `setting_sources=["user"]` or `setting_sources=["project"]`.